**Q: What lists go inside `autoModeRules`? Claude Desktop on 3P.**

The `autoModeRules` object, which configures Auto mode in Claude Desktop on 3P (third-party mode), holds four arrays of strings:

- `allow` lists exceptions to the soft deny rules.
- `soft_deny` lists actions that Auto mode blocks unless the user asked for them.
- `hard_deny` lists actions that Auto mode blocks even when the user asked for them.
- `environment` lists the hosts, repositories and services that Auto mode trusts.

Begin each list with `$defaults` to keep the built-in rules, then add your own lines:

```json
{
  "allow": ["$defaults"],
  "soft_deny": ["$defaults"],
  "hard_deny": ["$defaults"],
  "environment": ["$defaults"]
}
```

The object also accepts one boolean, `classifyAllShell`. An unknown member makes the value malformed, which turns Auto mode off on the device until you correct it.